"Warm, but not syrupy" is the quality bar for verses in a greeting-card app built on Claude. To compare two prompts, the developer has a judge model score each verse separately, then subtracts one average from the other. The gap is small, and he cannot tell whether it means anything.

With criteria this fuzzy, a pairwise blind comparison tends to be more accurate than scoring each side alone and subtracting. Model judges are better at deciding which of two outputs is better than at placing a single output on an absolute scale. In this setup the judge reads the customer's request and both candidate verses, typically one from the current system and one from a baseline, without knowing which is which, and picks the better one. A short rubric is optional. The developer randomizes which verse is A on every case and allows `tie` or `both_bad`.